# Decision Guide: Categorizing a Reconciling Item

A reconciling item is a difference found when general ledger (GL) balances are compared with a subledger, a bank statement or third-party data. The reconciliation skill in Anthropic's finance plugin, published in the anthropics/knowledge-work-plugins repository, sorts such items into three categories. The questions below lead to the right one.

**Does the item exist because of normal processing timing, and will it clear without action?** If so, it is Category 1, Timing Differences.
- It covers outstanding checks pending bank clearance, deposits in transit pending bank credit, items posted in one system and awaiting interface to the other, and transactions awaiting approval to post.
- No adjusting entry is needed. The item should clear within the normal processing cycle, typically 1-5 business days.

**Does it take a journal entry to correct?** Then it is Category 2, Adjustments Required.
- Unrecorded bank charges qualify, including bank fees, wire charges and returned item fees, as does unrecorded interest income or expense.
- So do recording errors (wrong amount, wrong account, duplicates), entries missing from one of the two systems, and classification errors.
- Prepare an adjusting journal entry to correct the GL or subledger.

**Is there no immediate explanation?** The item belongs in Category 3, Requires Investigation.
- This group holds variances with no obvious cause, amounts contested between parties, aged items that have not cleared within expected timeframes, and unexplained differences of the same type that return each period.
- Investigate the root cause, document the findings, and escalate if the item stays unresolved.

The skill assists with the workflow and does not provide financial advice, so qualified financial professionals should review the reconciliation before sign-off.